**Pausing the flow of usage numbers after a pilot**

Marisa ran a three-month trial of Claude Desktop at a logistics company and tracked sessions and tokens per person to size the rollout. The decision is made, and she no longer wants the apps sending counts.

The control is in the Enterprise Admin Console. She goes to **Organization settings > Desktop 3P > Telemetry & updates** and turns off the **Report desktop usage to this organization** switch, the same switch that starts usage analytics.

When she next opens the **Desktop usage** page, the counts are hidden. Hidden is not the same as erased: turning the switch off doesn't delete counts or records that Anthropic has already stored. Removing those is a separate action on the same page, the **Delete** button next to **Stored usage data**.